A multi-VM deployment of MCP tunnels on Claude Platform (research preview) replicates the Docker Compose stack across hosts with shared credentials: the same tunnel token and certificates work on all replicas. Each host needs a copy of the `mcp-tunnel/` directory, a `TUNNEL_TOKEN` value and a start command. In the programmatic flow that looks like this:

```bash
export TUNNEL_TOKEN=$(sudo cat data/tunnel-token)
docker compose up -d
```

In the manual flow, set `TUNNEL_TOKEN` to the value copied from the Claude Console instead.